Omar gets two requests in one morning. Analysts complain that Claude asks them to log in again every day, and a manager wants one contractor made to sign in again right away. The company uses in-app AWS sign-in, where users authenticate through IAM Identity Center, in Claude Desktop on third-party inference (3P) with Amazon Bedrock.

Both answers lie in IAM Identity Center. The **AWS access portal session duration** setting, found under IAM Identity Center → **Settings** → **Authentication**, governs how long users remain signed in across app restarts. It defaults to 8 hours and can go up to 90 days, so Omar can lengthen it for the analysts' sake. To make the contractor sign in again sooner, he deletes that user's active session from the IAM Identity Center console.